**I'm new to sell-side writing and I'm drafting the history pages of an initiation report with the initiating-coverage skill from anthropics/financial-services. Is it just a list of dates?**

A dated list is only one of four parts. The skill's report template opens Company History with a founding story: who started the company, when, why, and what the initial vision was. Next comes a year-by-year timeline of key milestones, such as funding, product launches, partnerships and geographic expansion. A third part describes any major turning point or pivot, and it is written only if applicable. The history closes with a part headed "[Company Name] Today," which covers the company's current position, recent developments and current strategy.